**Do I need an adapter layer around the Google Cloud client?**

*I was about to write a wrapper that translates our `Anthropic()` calls into whatever methods the Google Cloud client has. And what's the equivalent object for the `ant` CLI?*

Skip the translation. Once constructed, an SDK client for Claude Models on Google Cloud (Anthropic managed) takes the same calls as `Anthropic()`. In Python:

```python
from anthropic import AnthropicGoogleCloud

client = AnthropicGoogleCloud()
client.messages.create(...)
```

Calls under `client.beta.sessions.*` follow the same pattern. Matching method names don't guarantee matching features, though: the platform has per-feature limits, so check the availability of each feature you depend on. These clients are also in beta.

As for `ant`, there is no equivalent object. The CLI has no client to construct.